**Total content of the plugin-dev plugin**

The plugin-dev plugin (Plugin Development Toolkit) is a toolkit for developing Claude Code plugins. By its README's count, it holds about 11,065 words of core skill text across 7 SKILL.md files and about 10,000+ words of detailed reference guides. It also lists 12+ working examples, covering hook scripts, MCP (Model Context Protocol) configs, plugin layouts and settings files, along with 6 utility scripts for validation, testing and parsing.